Working in a terminal on a remote machine that has no browser doesn't rule out an OAuth login to the Claude API. The Anthropic CLI (`ant`) normally opens a browser to sign you in, but it can print the authorize URL as text and take the resulting code as terminal input. A person still has to complete these steps, so non-interactive jobs belong on Workload Identity Federation. The command for this mode is `ant auth login --no-browser`.